A team may prefer that Claude stay out of new posts in a channel unless someone calls on it. Any member of the channel can ask for this change, which quiets the whole channel, and from then on people with a request write @Claude in their post. The request switches off Claude Tag's Respond automatically setting, the per-channel control over whether untagged messages get an answer from Claude.